**`subscribe()` on `IZoomVideoSDKAudioHelper`**

`subscribe()` is the `IZoomVideoSDKAudioHelper` method that subscribes an app to raw audio callbacks in the Zoom Video SDK for Linux, and `unSubscribe()` is its counterpart. The Zoom plugin's video-sdk skill names it as one of two steps for receiving other participants' audio. The other step is implementing the audio callbacks in `IZoomVideoSDKDelegate`.

```cpp
IZoomVideoSDKAudioHelper* audio = video_sdk_obj->getAudioHelper();
audio->subscribe();
audio->unSubscribe();
```